A junior developer at a language school has gathered the room name, the user's name and a credential from the server, yet her Flutter screen still never enters the video call. She has prepared the settings but has not written the line that acts on them. In the Zoom plugin for Claude, found in the `anthropics/knowledge-work-plugins` repository, the Flutter Video SDK example joins a session by awaiting `zoom.joinSession` with a `JoinSessionConfig` object:

```dart
final joinConfig = JoinSessionConfig(
  sessionName: 'my-session',
  token: '<VIDEO_SDK_JWT>',
  userName: 'Mobile User',
  audioOptions: {'connect': true, 'mute': true},
  videoOptions: {'localVideoOn': true},
);
await zoom.joinSession(joinConfig);
```

Creating the config and calling `joinSession` are separate steps in the example's flow, the second and third of four. She adds `await zoom.joinSession(joinConfig);` after building `joinConfig`, and then has her UI react to session and user event callbacks.